**Keys of the `auth` hash for an OAuth vault credential (Claude Managed Agents, Ruby)**

`auth` is the hash that describes a credential stored in a vault, the holder of MCP server credentials in the beta Claude Managed Agents API. The OAuth form has five keys. `type` is `"mcp_oauth"`, `mcp_server_url` is the MCP server's address, `access_token` is the token, `expires_at` is a timestamp string, and `refresh` is a nested hash of refresh details.

```ruby
auth = {
  type: "mcp_oauth",
  mcp_server_url: "https://mcp.slack.com/mcp",
  access_token: "xoxp-...",
  expires_at: "2026-04-15T00:00:00Z",
  refresh: refresh_settings # hash with token_endpoint, client_id, scope, refresh_token, token_endpoint_auth
}
```